**Q: How do I view a raw `.yuv` capture from the Zoom Linux SDK and turn it into an MP4?**

A: Use ffplay to watch it and ffmpeg to convert it, stating the format each time because raw YUV files have no headers. The Linux Meeting SDK guide in the Zoom plugin for Claude uses these two commands:

```bash
# Play
ffplay -video_size 640x360 -pixel_format yuv420p -f rawvideo video.yuv

# Convert to MP4
ffmpeg -video_size 640x360 -pixel_format yuv420p -f rawvideo -i video.yuv -c:v libx264 output.mp4
```

`-video_size WxH` gives the frame dimensions, and the guide says to check the output filename for them. `-pixel_format yuv420p` is the I420/YUV420 planar format. `-f rawvideo` marks the input as raw video with no container.